# Deciding whether to use a message thread

A message thread is a beta option on the Claude Messages API. Adding the `thread` field to `POST /v1/messages` makes the server keep the conversation briefly, so follow-up requests can omit everything already sent. Four questions settle whether it fits an application.

**Does the conversation run for many turns?** Threads are meant for long multi-turn loops, such as an extended chat or an agent that calls tools repeatedly. Without a thread, each turn uploads, validates and tokenizes the whole history again. With one, the requests remain small, and time to first token remains lower and steadier as the history lengthens.

**Is the goal a smaller bill or more rate-limit headroom?** A thread provides neither. Pricing and rate limits are the same whether or not the `thread` field is present, even though fewer bytes travel in each request.

**Is the goal automatic prompt caching?** Storing a conversation in a thread is not caching. The developer still picks the cache breakpoints, just as in stateless code, although some caching limits differ for threads.

**Is the goal to stop storing history in the application?** That is not possible with this feature. The application remains the source of truth and has to retain every message, Claude's replies included. No response reveals whether the API actually stored that turn, so the code that resends the full conversation in a new thread (called a replay) has to exist from the first release.

A team that answers yes to the first question and can keep its own transcript has a good case for a thread. A team that wants only lower costs, caching without breakpoints or server-side history needs something else.